A mobile developer has spent the whole afternoon in one Claude Code conversation with approvals happening automatically. Suddenly she is asked to approve an action by hand, alongside this message:

```text
Auto mode classifier transcript exceeded context window — falling back to manual approval (try /compact to reduce conversation size)
```

Auto mode sends the conversation to a classifier model before approving an action. This message appears when the conversation is too long for that classifier request and Claude Code can't compact it on its own. In an interactive session, auto mode falls back to a normal permission prompt for that action.

She has two things to do. First, she approves or denies the action in the prompt that appears. Then she runs `/compact` to reduce the conversation size, so that subsequent actions fit within the classifier window again.